Back from a meetup, the lead developer of a language-learning app wants to try two extras that a speaker mentioned for long-running agents. Her lesson-review agent already works, so she assumes both are switched on for her account.

They are not. The two features, MCP tunnels and dreaming, belong to Claude Managed Agents but sit in a research preview that is more limited than the Managed Agents beta. The beta itself can be used with cloud or self-hosted sandboxes without applying. The research preview differs: enabling MCP tunnels or dreaming takes an access request, made at https://claude.com/form/claude-managed-agents.

She submits the form and leaves both features out of the lesson-review design until access is enabled. The rest of the agent keeps running under the ordinary beta with the `managed-agents-2026-04-01` header.